The theme-factory skill in Anthropic's anthropics/skills repository includes instructions for a custom theme, to be used when none of the existing themes works for an artifact. Claude is to generate a new theme similar to the pre-set ones, using any basic description provided to choose appropriate colors and fonts. The theme gets a similar name, describing what the font and color combination represents. Claude is told to show it for review and verification and only afterward to apply it.